**Q: A config file I inherited has `claude-sonnet-5-6` in it, and I've never seen that name. Typo, or a real model? If it's real, what's it for and what are we paying?**

It's real. `claude-sonnet-5-6` is the model ID for Claude Sonnet 5.6, which Anthropic launched on December 21, 2026. The model was built for well-scoped coding, agent, and enterprise workloads.

Its launch price was $2 USD per MTok of input and $10 USD per MTok of output, where an MTok is one million tokens. At those rates, a job that sends 3 MTok of input and gets back 1 MTok of output from Claude Sonnet 5.6 comes to $6 plus $10, or $16 USD.